A public library's developer is adding a book-recommendation helper to the catalog website. A colleague at another branch shares working settings from Microsoft Foundry, where the model name reads `claude-sonnet-5-6`, but this library's infrastructure runs on Amazon Bedrock (bedrock-runtime). Can the name be copied as it is?

It can't, because Bedrock is the one platform where Claude Sonnet 5.6 has a different model ID:

```text
global.anthropic.claude-sonnet-5-6
```

The short form is correct on the five remaining platforms: the Claude API, Microsoft Foundry, Claude Platform on AWS, Claude Models on Google Cloud (Google managed), and Claude Models on Google Cloud (Anthropic managed).

```text
claude-sonnet-5-6
```

The two AWS routes are easy to confuse. Claude Platform on AWS takes the short ID, while Amazon Bedrock (bedrock-runtime) needs the `global.anthropic.` prefix.